# Decision Guide: What Your Plant's Systems Change in `daily-production-report`

`daily-production-report` is the morning production report skill in the Claude for Manufacturing plugin. The questions below show how a plant's setup affects what it reads and draws.

**Is there a consolidated dataset?** The skill requires one. It comes from the `data-consolidate` skill and serves as the primary input.

**Are there no connectors at all?** The skill runs on export-only data. With or without connectors, it writes nothing to any system of record.

**Which ERP (enterprise resource planning system) is connected?** The skill reads Oracle NetSuite or Infor M3 for standard cost and open work orders. One exception applies: Infor M3 supplies no standard cost per part. A plant on Infor M3 gets its cost through the cost read order in the plant profile instead.

**Is a CMMS (maintenance management system) connected?** If so, maintenance work orders in progress are read through that connector, and Limble is the skill's worked example. If not, the skill falls back to the maintenance export.

**Does the plant have a floor plan on file, or can it attach one?** Then the report also includes a schematic of the floor showing each machine's OEE (overall equipment effectiveness), availability and downtime where the machine sits. Setup happens once. The user attaches a PDF or image, which is read a single time and never stored. A person confirms the layout, and it is saved in the `### Floor layout - <site>` section of the plant profile, also called the plant setup page. Both the floor layout and the floor plan are optional inputs.